Rania maintains an MCP server for a logistics company, and warehouses connect new data sources to it during the day. Each connection adds things that agents could watch, but clients only learn about them after someone restarts the app.

The MCP Events extension (SEP-3415, Final, created 2026-10-05) covers this with a change notification. Her server first declares it in the capabilities returned from `server/discover`:

```jsonc
"capabilities": {
  "extensions": {
    "io.modelcontextprotocol/events": { "listChanged": true },
  },
}
```

Having declared `listChanged: true`, the server sends `notifications/events/list_changed` when the set of event types changes at runtime. It also sends it when an existing type's descriptor changes, meaning its `description`, `delivery`, `inputSchema` or `payloadSchema`. A plugin being loaded, a data source being connected and a schema gaining a field all qualify. The notification reaches only clients that opted in on a `subscriptions/listen` stream.